Five SDK languages let a developer skip authoring a Claude API tool schema manually. A Java team annotates a class, a Ruby team subclasses `BaseTool`, and a Go team puts `jsonschema` tags on struct fields. In TypeScript the starting point is a Zod schema, and in Python it is the signature of the function. The schema that describes the tool's inputs is then produced automatically from that construct. The feature responsible is the Tool Runner in the Claude SDKs, which is in beta.